The `eager_input_streaming` option belongs to tool use in the Claude Messages API, where it enables fine-grained streaming of parameter values. It is turned on tool by tool, so a developer chooses which tools use it. The default behavior without it is buffering: the API holds each key and value of a tool call's `input` until it is complete, then emits it as chunked partial JSON, which can leave delays between streaming events while the model generates a value.